Months ago, a case manager in a construction firm's legal department told site supervisors to keep their records for a dispute. Now she wonders what other notices follow over the life of that instruction, since people forget, matters shift and cases end. The instruction is a discovery hold, also called a litigation hold. The `/legal-response` skill in Anthropic's Legal Productivity Plugin divides these notices into four sub-categories.

The first is the initial hold notice to custodians, the people who need to preserve material. The second is a hold reminder or periodic reaffirmation. The third is a hold modification, which is a scope change, and the fourth is a hold release. The inquiry type is `hold` or `discovery-hold`. An unclear or disputed preservation scope is an escalation trigger that stops a templated response. Drafts are not legal advice and should receive qualified legal review.